**Five entries on the Claude Fable 5.2 specification sheet, defined**

**Context window.** Claude Fable 5.2 has a window of 1M tokens. Tokens are not words, and the conversion depends on the tokenizer. The current tokenizer arrived with Claude Opus 4.7 and fits roughly 555k words, or 2.5M Unicode characters, into 1M tokens. Models older than Claude Opus 4.7 fit about 750k words into the same token count.

**Max output.** The limit for Claude Fable 5.2 is 128K tokens, a figure that describes the synchronous Messages API. What the model produces is text, while its input can be text and images.

**Reliable knowledge cutoff.** This is the date through which a model's knowledge is most extensive and reliable. It is June 2026 for Claude Fable 5.2, whose training data cutoff is also June 2026. Claude Haiku 5.5 shares the June 2026 reliable cutoff, and Claude Opus 5.6 and Claude Sonnet 5.6 reach to October 2026.

**Thinking.** Under adaptive thinking, the model itself decides how much to think, and the effort parameter steers that decision. Extended thinking is a different mechanism: the manual `budget_tokens` mode found on earlier models. Claude Fable 5.2, Claude Opus 5.6 and Claude Sonnet 5.6 are marked "Adaptive (always on)". Claude Haiku 5.5 is marked "Adaptive" without the always-on qualifier.

**Comparative latency.** The label is a rank relative to the current lineup, not a measurement in seconds. Claude Haiku 5.5 is Fastest, Claude Sonnet 5.6 is Fast, and Claude Opus 5.6 and Claude Fable 5.2 are both Moderate. The time that a real request takes varies with the length of the prompt, the length of the output and the thinking effort.